**Q: I'm new to project tags in the Claude API. I wanted to see the values for one of our tag keys, but I got `tag_key_not_list` back. Did I do something wrong?**

That error describes how the key is configured. A project tag key can either work from a list of values or accept any value, and `tag_key_not_list` (HTTP status 400) means this key accepts any value. For such a key, the Claude API's beta Project Tag Keys endpoints neither list its values nor add values to it. If you need a list to read and extend, an owner can switch the key to a list in claude.ai's settings. The error's `details` object is `BetaTagKeyNotListErrorDetails`.